**Undoing the move to group configurations**

Moving Claude Code server-managed settings to per-group configurations on an Enterprise plan is reversible, and reversing it doesn't delete the work: the group configurations are kept. Members go back to the organization's single shared configuration, provided the organization has one. To do this, use the banner at the top of **Organization settings > Claude Code > Managed settings** on claude.ai and switch to organization-wide mode.